On calls at a utility company's help desk, Omar can see the caller's browser, but the button he needs to show is far down a long page. He would like to move the page himself once the caller agrees.

The Zoom Cobrowse SDK has a feature for this called remote assist, which lets the agent scroll the customer's page when it is enabled. The developer turns it on in the settings passed to `ZoomCobrowseSDK.init` on the customer page:

```javascript
const settings = {
  remoteAssist: {
    enable: true,
    enableCustomerConsent: true,        // Customer must approve
    remoteAssistTypes: ['scroll_page']
  }
};
```

Here `enable: true` switches the feature on, `remoteAssistTypes: ['scroll_page']` names scrolling as the kind of assistance, and `enableCustomerConsent: true` means that the customer must approve. With these settings, Omar can scroll only with the caller's approval.